**Q: Am I right that Anthropic's HIPAA-eligible offerings come with a condition, and that there's one place to look up its data-handling commitments?**

Right on both counts. The place is Anthropic's Trust Center, where the company publishes its certifications, its sub-processors and its data-handling commitments. Those commitments include the availability of HIPAA-eligible offerings, and the condition is that they are available to customers who execute a Business Associate Agreement. HIPAA is a privacy framework in the United States that may apply to patient data. Anthropic describes the Trust Center this way in its Enterprise AI Transformation Guide for Life Sciences.